To format code and have all lint issues fixed automatically in the Anthropic SDK for TypeScript repository, a contributor runs:

```sh
$ pnpm fix
```

Linting alone is done with `pnpm lint`. According to CONTRIBUTING.md in anthropics/anthropic-sdk-typescript, the tools that the repository relies on for formatting its code are the npm packages prettier and eslint.